`traces.content_mode` is a read-only String in the Anthropic Terraform provider's `anthropic_telemetry_destination` data source. It states what the spans exported to an OpenTelemetry destination contain. Two values are available, "metadata_only" and "content". The field belongs to the `traces` attribute, which groups the destination's settings for the traces it receives.